A telemetry collector that requires a token cannot be authenticated through `otlpHeadersHelper` or `otlpAuthMode` in Claude for Government, as those two keys are not delivered. The token travels instead as a request header, for instance Authorization. Because that header is handed to every member's app, which transmits telemetry straight to the collector, the right choice is a credential limited to sending data there. Administrators enter it on the admin portal's **Config** page under **Telemetry headers**, a setting that covers all products and starts with no headers.